A veterinary clinic chain lets Claude look up appointment slots on its own servers. The developer mistyped an address during installation, fixed it, and saw a test lookup succeed. She wonders whether anything is left to do.

Her connection is a Claude Enterprise MCP tunnel, and correcting its domain or ID has one stage after the right value is deployed: revoking unused credentials. An Owner (Owner or Primary Owner) does the revoking from **Organization settings > Tunnels** in claude.ai. Setup tokens obtained for the correct tunnel are always revoked. If another tunnel was involved, tokens and the certificate authority (CA) left on that wrong tunnel go too, except those one of its installs still uses. Revoking a CA makes requests fail immediately on installs still using it.

For a research preview tunnel, this procedure needs release 3.0.0 or later.